`authorization_check_unavailable` is an `error.details.error_code` that comes with a 503 error and a `Retry-After` header. The Admin API's register, activate, and attach requests for External Storage, meaning customer-owned storage with Enterprise Frontier Safeguards (EFS, in beta), can all return it. It means that Anthropic's approval of customer-owned storage couldn't be checked at that moment, and nothing changes. Wait the number of seconds in the `Retry-After` header, then send the same request again.